**What the Claude Platform tutorial "Build a tool-using agent" contains**

The Claude Platform tutorial titled "Build a tool-using agent" constructs a calendar-management agent in five concentric rings. A ring is a complete, runnable program that adds exactly one concept to the ring before it. The first ring makes a single tool call, a later one has the reader write the agentic loop by hand, and that loop is finally swapped for the tool runner SDK abstraction. The example tool is `create_calendar_event`. Any ring can be pasted into a fresh file and run without code from the earlier rings.